**Q: We're bringing our own IP into a services engagement. Am I right that the legal plugin's contract review expects us to keep what we already owned?**

Yes. For intellectual property clauses, the /review-contract skill in Anthropic's legal plugin says each party should retain ownership of its own pre-existing IP. The review goes further than that point. Claude is told to examine who owns IP developed during the engagement, any work-for-hire provisions and their scope, and open source considerations. License grants are checked for scope, exclusivity, territory and sublicensing rights. Feedback clauses, which grant rights in suggestions or improvements, are on the list as well.